# Anatomy of a compliance review item

A compliance review item is one stored item that the organization it belongs to can read for review. The Claude API's Compliance API (beta) returns one as a `BetaComplianceReviewItem` object from `GET /v1/compliance/review/items/{item_id}`. Its `type` is always `compliance_review_item`, and its other fields answer a handful of questions.

**What is it, and whose is it?** `item_id` identifies the item. `organization_id` is a UUID, and for a message it names the organization that sent it. `workspace_id` (`wrkspc_...`) is null when the item isn't attributed to a workspace, and `user_profile_id` (`uprof_...`) is null when no profile was recorded. Whatever is particular to the kind of item is held in `details`.

**When?** For a message, `created_at` is the moment Anthropic received the call. `content_expires_at` is the deadline for reading the item and saving any copy you need, although the item can become unreadable before then.

**Why can you see it?** `read_reason` gives the answer. The type `safeguards_review` means that Anthropic flagged the item for your organization to review.

**Who sent it?** `actor` holds the attribution for a message, or null if no sender was recorded. It takes one of these forms:

| `type` | Fields |
|---|---|
| `user_actor` | `user_id`, `email_address` |
| `api_actor` | `api_key_id` |
| `service_account_actor` | `service_account_id` (`svac_...`) |
| `federated_actor` | `provider`, `subject` |

An `api_actor` appears when the message is attributed to neither a user nor a service account. New actor types can be added, so accept one that you don't recognize.